**Briefing for Claude admins: Claude Data**

**Default state.** When Anthropic announced that Claude Data was generally available, it said that the product was on by default on Team plans. On Enterprise plans, it was set to turn on by default on November 20. An admin is not bound to either default and can change the setting at any time in Organization settings > Artifacts.

**Requirements.** Every paid Claude plan includes Claude Data, across web, desktop, and mobile. A data connector is also required, for example a connection to a warehouse or a CRM.

**What the release contained.** The announcement listed data stories, certified queries, live sharing, design systems, caching, and tracked changes. Certified queries and live sharing carried a beta label, and these two are described below because they concern which queries people use and whose results they see.

**Certified queries (beta).** An organization's data team can certify the queries that everyone should use. A chart built on one of those queries displays a certified badge.

**Live sharing (beta).** A colleague who opens a shared dashboard sees up-to-date numbers, and this holds even when that colleague has no access to the connectors behind the dashboard. The feature has a limit: viewers get the results of the queries that the person sharing has approved, and they can't use that person's access to run any other queries.